**When a Claude Desktop write needs the real header value**

Renaming a header or server, writing the Claude Desktop configuration for the first time, or pointing headers at a different destination (a new `baseUrl`, for example) all call for the actual header value in the Admin API write; otherwise the response is `400`. In other writes, saved values in `headers` and `customHeaders` maps can stay hidden, and a read never reveals them. They are preserved by sending back the text that the read shows in their place: `[stored on server - enter a new value to replace]`.